# How to Test a Fundraising Goal with an Interactive Gift Pyramid in the Claude App

Use these steps when a campaign number is on the table and you want to judge its feasibility before committing to the campaign or to a feasibility study. The result is a gift pyramid, meaning the goal split into tiers from the lead gift down, which Claude draws inline.

**1. Put the goal in your message.** No file is required. A goal number typed directly into the prompt gives Claude enough to draw the shape.

**2. Ask for prospects as well as gifts.** Include the phrase "qualified prospects I'd realistically need". This wording brings out the 3-to-1 math, the several prospects needed behind each closed gift. A bare "show me a gift pyramid" tends to return tiers with no pipeline reality check.

**3. Ask Claude to do the comparison.** Adding "flag where I'm thin" has Claude call out the tiers where your pipeline probably falls short, instead of only listing requirements.

A prompt that combines these steps:

```text
We're thinking about a $2M capital campaign. Show me what the gift pyramid
needs to look like, meaning how many donors at each tier and how many
qualified prospects I'd realistically need behind each one. Let me drag the
goal and watch the shape change, and flag the tiers where I'm probably thin.
```

**4. Click the tiers that worry you.** Selecting a tier makes Claude set its prospect requirement against a typical pipeline for an organization of your size. It names the gap and the two or three ways campaigns usually close it.